**First running result replaced by a final result (Claude API)**

A first running result is the initial `running` result of an async tool call. If Claude's response to it is left out of `messages` (it was empty, say) and the call then finishes, replace that block in the last `user` message with the final result alone, keeping the job ID or other identifier:

```json
{
  "role": "user",
  "content": [
    {
      "type": "tool_result",
      "tool_use_id": "toolu_01",
      "content": "Job 12: 227 passed, 1 failed: test_login"
    }
  ]
}
```

One block with both texts is accepted, but wording that says work is still running can lead Claude to call `wait` and not report the outcome.